**Which config changes cost a cache miss in a commerce agent?**

A prompt cache hit depends on the tools and system text at the start of a request staying byte-identical. In the anthropics/commerce-agents reference agents, some configuration values are written into those bytes, so editing one requires a redeploy and makes the following request a miss. According to the commerce-builder plugin's commerce-prompt-caching skill, the values with this effect are every field tagged `(prompt)` in `commerce_common/config.py` or a role config, together with `enable_analysis` and `max_items_per_change`, two fields read by the merchant tool builder.